The runbook for a ski resort's Claude-based guest chatbot has a single line for letting Anthropic use the resort's Google Cloud key. The engineer updating it wonders whether one command really covers the job.

It takes two. With customer-managed encryption keys (CMEK) on Google Cloud KMS, Anthropic's service account receives two roles on the key, and the gcloud CLI steps run `add-iam-policy-binding` once per role. Both commands use the same project, location, key ring and member, and only `--role` changes:

```bash
gcloud kms keys add-iam-policy-binding <your-key-name> \
  --project=<your-project-id> \
  --location=<region> \
  --keyring=<your-keyring-name> \
  --member="serviceAccount:anthropic-cmek-client-us@gcp-anthropic-cmek-clients.iam.gserviceaccount.com" \
  --role=roles/cloudkms.cryptoKeyEncrypterDecrypter

gcloud kms keys add-iam-policy-binding <your-key-name> \
  --project=<your-project-id> \
  --location=<region> \
  --keyring=<your-keyring-name> \
  --member="serviceAccount:anthropic-cmek-client-us@gcp-anthropic-cmek-clients.iam.gserviceaccount.com" \
  --role=roles/cloudkms.viewer
```

The member address is Anthropic's published one, and it is never replaced by an address sent over email or chat.